**Is a leftover diff after apply normal with the Anthropic Terraform provider?**

*I've used providers where a second plan always shows a bit of noise, and I've learned to ignore it. Should I treat this one the same way?*

Don't ignore it here. After an apply with the Anthropic Terraform provider (beta), run the plan one more time:

```bash
terraform plan
```

The expected result is `No changes`. A plan that proposes changes you didn't make is a bug, and the place to report it is the issue tracker of the `anthropics/terraform-provider-anthropic` repository on GitHub, at https://github.com/anthropics/terraform-provider-anthropic/issues. This extra plan is the check to run after applying your first configuration.